A freelance developer ran `/login` in Claude Code, yet none of the plugins he enabled on claude.ai show up in his terminal. His shell profile still exports `ANTHROPIC_AUTH_TOKEN` from an earlier client project.

That leftover variable is a likely cause. Plugins turned on for a claude.ai account sync into Claude Code terminal sessions (v2.1.273 or later) only when you are signed in with that account. A completed `/login` doesn't help in a session where something else provides the credential in its place. Three things do that:

* the `ANTHROPIC_AUTH_TOKEN` variable
* the `CLAUDE_CODE_OAUTH_TOKEN` variable
* an `apiKeyHelper` script

In such a session, claude.ai plugins neither sync nor load. He should check for all three and start Claude Code in a session where the claude.ai sign-in is the credential in use.